**I removed a host in the Enterprise Admin Console and it's still reachable**

*We pushed several Claude Desktop on third-party (3P) settings at once, including dropping a host from `allowedEgressHosts`. What's holding it open?*

One of the other changes may be the cause. In Claude Desktop 20.3155.0 or later, a changed egress allowlist normally applies without a restart. But when the configuration comes from the Enterprise Admin Console or a bootstrap server and another changed setting needs a restart, the new list waits for that restart too. The host you removed stays open until then.

Check device versions as well. Before Claude Desktop 20.3155.0, any change to the list from the console or a bootstrap server waits for the restart.